Poor reason-code coverage, such as inconsistent codes or a log heavily weighted to "Other", is worth surfacing to a plant, and it would vanish if the codes were tidied before the report saw them. That is why the claude-for-manufacturing plugin's downtime record contract has `breakdown-diagnosis` pass codes through without normalizing them. `daily-production-report` then reports the coverage problem as a finding. If `reason_code` is missing altogether, the report does not block; it degrades and names the same coverage problem.